# Decision guide: which organization check applies after a Claude Desktop on 3P data copy

An administrator can move a user's Claude Desktop on third-party (3P) data by copying the application-data directory and related folders to a new device. If chats, tasks, Code sessions, or projects are missing afterward, one thing to verify is the organization. How you verify it depends on where the devices get their configuration.

## The devices are managed with MDM

With MDM (mobile device management), compare the `deploymentOrganizationUuid` setting in the managed configuration of each device.

| Old device | New device | Result |
|---|---|---|
| Sets a value | Sets the same value | The check passes |
| Doesn't set it | Doesn't set it | The check passes |
| Sets a value | Sets a different value | The check fails |
| Sets a value | Doesn't set it | The check fails |
| Doesn't set it | Sets a value | The check fails |

## The devices use the Enterprise Admin Console

Open the account menu at the bottom of the sidebar on the new device. It should show the organization that the old device shows. If the name is different, look for a managed profile that keeps the device off the admin console, and act on what you find:

* **Such a profile exists.** Remove it. The user then relaunches Claude Desktop and signs in if the app asks.
* **No such profile exists.** The user picks your organization from the account menu and signs in if the app asks.

Look for the profile first, because choosing the organization from the menu is the step for a device that has no such profile.